**New to this. My `system` parameter is just a string. How do I tell the Claude API exactly where the cached part of my system prompt ends?**

Switch `system` from a plain string to a list of text blocks, then add a `cache_control` marker to the block that ends your static content. That marker is an explicit breakpoint: it declares the prefix that prompt caching stores server-side and reuses on later calls. With Anthropic's Python SDK it looks like this:

```python
client.messages.create(
    model=MODEL,
    max_tokens=512,
    tools=TOOLS,
    system=[{"type": "text", "text": STABLE_PREFIX, "cache_control": {"type": "ephemeral"}}],
    messages=[{"role": "user", "content": question}],
)
```

Here `STABLE_PREFIX` holds your system prompt text. Keep it byte-for-byte the same across requests, because any change above the breakpoint triggers a new cache write.